To track builds, a payroll software vendor adds a `build_id` form field beside the zipped plugin collection that it sends for checking. Every request now fails with `400`.

The endpoint is `POST /v1/organizations/plugin_marketplaces/validate_archive` in the Claude Enterprise Plugins API, which checks a `.zip` of a marketplace directory without storing it. It wants `multipart/form-data` with a single part, `archive`, sent as a file part with a file name. A different body type, a missing or repeated `archive`, a part that is not a named file, or any additional form field produces `400`. The vendor drops the field and sends only the file, here in Python:

```python
import anthropic

client = anthropic.Anthropic()

with open("marketplace.zip", "rb") as archive:
    report = client.organization.plugin_marketplaces.validate_archive(archive=archive)
```

Size fails differently: `413` comes back when the `archive` part or the request's declared body length exceeds 32 MB. Trim the archive, or validate a public GitHub repository by URL with `validate_repository`.